**HCL for limited networking on a Claude Managed Agents cloud environment? And which knobs loosen it?**

Use the `config` argument of `anthropic_beta_environment`, nesting `cloud`, `networking` and an empty `limited` object:

```hcl
resource "anthropic_beta_environment" "ci" {
  name   = "ci-env"
  config = { cloud = { networking = { limited = {} } } }
}
```

That gives the environment restricted network access. Three options widen it: `allowed_hosts`, `allow_package_managers` and `allow_mcp_servers`. Leave all three out to begin with, and add one only when the agent's job needs it. The Anthropic Terraform provider is in beta, so confirm the argument details on the resource's Terraform Registry page.